**Timeline: when each ERP setting gets filled in with Claude for Manufacturing**

Anthropic's Claude for Manufacturing plugin keeps a profile of the plant, and its ERP entries are settled at different moments.

**Once the ERP is live or its exports are in hand.** Step 1 of the `onboarding` skill loads `erp-scope.md`. The answers go into the `### ERP scope` section of the `## Plant context` block (`config-profile.md`). Each recorded answer spares a skill from making the same guess on every run.

**During onboarding, if the ERP is Infor M3.** Two limits are recorded. According to the reference, M3's item record has no revision field, so the part revision is either the item-ID suffix or on the drawing. Standard cost is not available from M3 to the plugin, so it goes on the gaps list, and the read order becomes last purchase price from purchase order lines followed by a supplied cost.

**Until the M3 time unit is recorded.** Onboarding asks which unit the work centers report setup and run time in. Operation times are not costed before that answer is on file.

**Until the plant names a staleness limit.** RFQ (request for quotation) staleness counts the business days an inquiry may wait on the customer before it is stale. The value stands at 5 business days, labelled *default, not plant-set*, until the plant supplies a number. `MFG_RFQ_STALE_DAYS` overrides it in the same way as the rate variables.

**Each time the user says yes to a fix.** Approved normalizations are not an onboarding question. The `data-consolidate` skill writes them, one row per rule, as approvals arrive.

**On every later run.** Whether someone is attending or the run happens overnight, the rules on the approved list are applied, and only those.